recover-eco-funds is a skill in the Circle Skills plugin, found in the Claude marketplace, that recovers USDC from one specific kind of deposit: a legacy Circle CLI Gateway deposit made with `--method eco`, whose fixed refund recipient is the SCA's backing EOA. Its description says to use it for legacy Eco intents, including ones that are stuck or expired.